Why did the numbers for last month's online course sales look so strange? Priya, who sells baking classes, has three explanations from three people, and none of them agree. She keeps her own order logs and student lists, and she wonders whether the story can be pieced together from those.

According to its marketplace listing, Lex's plugin "What If the Detective Built This" works that way. Part of its review is "the evidence chain rebuilt from your own records." An evidence chain here means the linked sequence of facts that shows what happened. For Priya, that means supplying her order logs and enrollment lists and asking Claude, with the plugin added, to have the Detective take a look. The listing's stated aim is to find out what actually happened before anyone acts.